**"Claude couldn't sign you in": look at the authorization server**

Benedikt manages identity systems for a furniture retailer. Store planners using Claude Desktop on 3P (third-party) report that a plugin's catalog connector fails with "Claude couldn't sign you in to `<server-name>` through this plugin." The desktop team has passed the ticket to him.

He is the right person, because the checks for this message concern the authorization server that handles OAuth for the plugin's remote MCP server. First, it needs a registration endpoint: sign-in outside Code requires dynamic client registration, and each user's first sign-in on a device registers a client. Second, it must accept this redirect URI:

```
claude://claude.ai/mcp-auth-callback/sdk
```

If the authorization server can't meet these requirements, the administrator can replace the plugin server with an entry in `managedMcpServers`, the setting for servers that the organization manages.